# When a Code session starts without gateway settings

A Code session in Claude Desktop on third-party (3P) can start without the `code` settings of a Claude apps gateway. When that happens, the session goes by the Claude Code managed settings on the device, so a `"merge"` choice made only at the gateway doesn't cover it. An administrator who wants Claude Desktop's policy values preserved in that case deploys the same value in the Claude Code managed settings of every device, under the key `parentSettingsBehavior`:

```json
{
  "parentSettingsBehavior": "merge"
}
```